**The label "How should Claude work in channels with guests"**

**How should Claude work in channels with guests** is the admin console's label for Claude Tag's guest setting. Claude's refusal in a Slack channel with guests refers to the same setting in other words, pointing to Claude Tag settings under Advanced -> "Allow Claude to work in channels with guests". In that message, "Claude Tag settings" links to the admin page where the setting lives. The role the message names is a claude.ai organization owner, not a Slack admin.